Session transcripts in Claude Managed Agents remain in place until they are deleted, since sessions are stateful resources. Zero data retention, abbreviated ZDR, is available here only for self-hosted Managed Agents under Legacy ZDR. Outside that case, "not eligible" is the ZDR status of dreams, the research preview jobs that read a memory store and past sessions to produce a new, reorganized store.